**How the Claude API builds tab-management output**

`new_tab`, `switch_tab`, `close_tab`, and `list_tabs` manage tabs in the browser use tool (`browser_toolset_20260801`). The Claude API renders their successful results from the `browser_state` block, so `content` is that one block alone. A `new_tab` result also needs exactly one `tab_opened` matching the active tab, as in this `content` value:

```json
[
  {
    "type": "browser_state",
    "tabs": [
      { "tab_id": "tab-1", "title": "Documentation", "url": "https://example.com/docs" },
      { "tab_id": "tab-2", "title": "Pricing", "url": "https://example.com/pricing", "active": true }
    ],
    "state_changes": [{ "type": "tab_opened", "tab_id": "tab-2" }]
  }
]
```